Marcus designs layouts for a fitness studio's live class website. Before he fixes the width of the video area, he needs to know how large it must be, and how much connection speed viewers need, for each level of picture quality.

The Zoom plugin's HD Video Resolution guide, part of Anthropic's knowledge-work-plugins repository, gives these thresholds for Zoom Web SDKs:

| Target resolution | Minimum container size | Bandwidth required |
|---|---|---|
| 360p | 480 × 270 | 600 kbps |
| 720p | 1280 × 720 (or 720 × 411 gallery) | 1.2-1.5 Mbps |
| 1080p | 1920 × 1080 | 2.5-3.0 Mbps |

The container is the page element that holds the video. The sizes matter because the SDK adjusts resolution to the rendered container. The guide warns that a container smaller than 1280×720 will not get 720p and will scale down automatically. For a single instructor at 720p, Marcus reserves 1280 × 720.